A novelist is sending an unfinished manuscript to early readers and wants the word "draft" stamped across every page. She has already saved the stamp as its own PDF. The pdf skill in Anthropic's anthropics/skills repository, Claude's guide to PDF processing, adds a watermark with the Python library pypdf:

```python
from pypdf import PdfReader, PdfWriter

watermark = PdfReader("watermark.pdf").pages[0]

reader = PdfReader("document.pdf")
writer = PdfWriter()

for page in reader.pages:
    page.merge_page(watermark)
    writer.add_page(page)

with open("watermarked.pdf", "wb") as output:
    writer.write(output)
```

`PdfReader("watermark.pdf").pages[0]` loads the first page of the watermark PDF, so her stamp belongs on that page. The loop calls `page.merge_page(watermark)` on every page of the manuscript and adds each one to a `PdfWriter`. The last two lines write the result to `watermarked.pdf`.